**We've piled up a lot of agent sessions and I'm keen to have Claude tidy our memory store with a dream. Should I just throw in as many transcripts as it takes on the first go?**

Begin with a small batch. A dream in Claude Managed Agents (research preview) accepts 1 to 100 past sessions alongside a memory store and produces a cleaned-up output store. Its cost grows roughly linearly with both the number of input sessions and their length, so more transcripts or longer ones raise the bill about proportionally.

Run a few sessions first and review the output store through the Memory Stores API or in the Claude Console. Once the curation quality satisfies you, scale up. The input store is never modified, so a disappointing trial result can be discarded.